A newly hired IT technician at a shipping company is asked to make Claude accounts appear automatically for staff. He holds an ordinary User role, and the company has not yet connected Claude to its corporate login.

Two things must be in place before he can set up automated provisioning, whether Just-in-time (JIT), which adds users at first login, or SCIM directory sync, which follows directory assignments. First, single sign-on (SSO) has to be set up already, and that includes domain verification and the SSO configuration with the company's Identity Provider (IdP). Second, the person doing the setup needs the right role: Owner in a Claude organization, or Admin in a Claude Console organization.

So the company completes domain verification and SSO first, and someone holding Owner (Claude) or Admin (Console) then configures the provisioning mode.